A household can still get analytics when the portfolio analytics platform turns down just one of its accounts. The advisor is offered the option of excluding that account, seeing the total adjusted to match, and having the remaining accounts analyzed. Whether to accept is the advisor's call, and altering the rejected account so that it passes is never an option. Anthropic's Claude for Financial Advisors plugin gives Claude this instruction in its meeting prep skill, `/pre-meeting`.